**Troubleshooting: unexpected results from List Academy Enrollments**

These entries cover the Claude API's beta endpoint `GET /v1/organizations/academy/enrollments`, which lists Academy Enrollments. Each enrollment shows one member's progress in a single Claude Academy course.

**The organization cannot use the endpoint.** Check the organization type. Access is limited to Claude Enterprise organizations. A Claude Platform (Claude Console) organization is excluded, and so is any organization with HIPAA readiness enabled.

**Only 20 enrollments come back.** That is the default page size. Raise `limit` (the range is 1 to 1000), and keep requesting while the response's `next_page` is not null, passing that token as the `page` query parameter. A `page` value is 1 to 1024 characters long.

**A member took a course, but no record appears.** The list covers current members only, and among their enrollments only the ones that count toward this organization. An enrollment usually counts toward the organization the member was signed in to when enrolling, so a member who enrolled while signed in elsewhere may be absent.

**A record from last week has vanished.** Enrollments can leave the list with no notice. Two examples of the cause are a member leaving the organization and a member deleting their Claude Academy data.

**A date filter was sent without the matching sort.** Requests that use `updated_at[gt]`, `updated_at[gte]`, `updated_at[lt]` or `updated_at[lte]` must also set `order_by=updated_at`. The values are RFC 3339 timestamps such as `2026-12-08T18:04:10Z`, and several filters can appear in one request to bound a range.

**Results include updates from before the lower bound.** This is expected behavior: `[gt]` and `[gte]` also return enrollments whose update came slightly earlier than the timestamp. A client that needs a strict cutoff can compare each record's `updated_at` itself.